**Decision guide: can a clinical-note-extract rule be relaxed?**

Teams adapting the clinical-note-extract skill, from the healthcare plugin in Anthropic's anthropics/healthcare repository, may want to loosen one of its extraction rules. The file to read before deciding is `failure-modes.md`. It describes itself as the evidence catalog for that decision, and it says the answer is usually no. Its stated basis is that each worker rule in `rules.md`, along with the orchestrator's completion report in `SKILL.md`, answers a failure that was observed and measured in real chart-abstraction work at academic medical centers. Eight failure modes are cataloged, and three are shown here against the change that would expose them.

**If the proposal is to put several notes in one prompt,** it conflicts with Rule 1, one note per call. The catalog's failure mode 1, batched-document recall collapse, is a sharp drop in recall on the later notes relative to handling each note alone. Nothing flags the loss, since there is no error and the findings are merely missing.

**If the proposal is to insist on a value for every required field,** it conflicts with Rule 2, null by default. Failure mode 2, required-field fabrication, describes what the model does when a required field is missing from the note: it supplies one. The catalog's examples are a full date of "2020-06-01" built from "June 2020", and a plausible drug substituted for a redacted name.

**If the proposal is to drop source spans,** it conflicts with Rule 5, cite every value. A span is the verbatim text that supports a value. Failure mode 8, uncitable values, covers values that look correct but have no span. A reviewer can verify such a value only by re-reading the whole note, which defeats the purpose of extraction.